While tidying an HTTP client, Dmitri found a header mentioning `ce-plugins` on the call that looks up a plugin for his company's Claude Enterprise organization. He wondered whether he could delete it.

He can, on one condition. Get Plugin (`GET /v1/organizations/plugins/{plugin_id}`) in the Claude API's Plugins API accepts the header `anthropic-beta: ce-plugins-2026-09-01` but does not require it. A request that leaves it out must send the `anthropic-version` header. If Dmitri removes the beta line, he has to make sure a version line is present, as in this curl request:

```bash
curl https://api.anthropic.com/v1/organizations/plugins/$PLUGIN_ID \
    -H 'anthropic-version: 2026-10-21' \
    -H "Authorization: Bearer $ANTHROPIC_API_KEY"
```

Keeping the beta header is also fine, since it is still accepted. Sending neither header does not meet the endpoint's requirements.